On tournament day, a fishing club has Claude enter weigh-in results into a desktop scoring program. Whenever a step breaks midway, the developer's recovery script wipes the conversation and starts the task over, which sometimes enters an angler twice.

The computer use toolset (`computer_toolset_20260801`) leaves room for recovery inside the same Messages API conversation. When a batch action (several `tool_use` blocks in one response) partly fails, the application answers every block. Completed actions get normal results, and the failed action gets `is_error: true` with a description. Each later action gets `is_error: true` with exactly `Not executed: an earlier computer action in this turn failed.` All results carry `"toolset_name": "computer"`.

From those `tool_result` blocks, a model such as `claude-opus-5-6` reads which actions succeeded, which one failed and which were skipped, then replans on its next turn. The script only has to send the results and call the API again.